**A conversation before the first ZDR request at a Bedrock-only company**

*Priya administers a company that reaches Claude only through Amazon Bedrock. She can accept Anthropic's terms and has console access to the AWS account. Tomas has done this setup before.*

**Priya:** We're offering zero data retention (ZDR) to eligible end customers. We have no Anthropic organization. Can I request access in AWS now?

**Tomas:** Create the organization first. Make a free account in the Verification Portal at https://portal.anthropic.com and select **Company or organization**. Your user profiles, whose IDs you send on end-customer requests, get created there later.

**Priya:** Does the organization matter that much?

**Tomas:** Yes, because you can't unlink an AWS account yourself. A company with existing profiles uses the organization on the Claude API that holds them. If the profiles are on Claude Platform on AWS, it asks its Anthropic account team how to get ZDR.

**Priya:** And in the Bedrock console?

**Tomas:** Sign in to the account and open **Trusted access programs**. The **Zero Data Retention for Platforms** card has **Request access**. Click it, click **Generate token**, copy the application token, and click **Continue to Anthropic**. Paste the token when the portal asks. Should the program or the button be missing, switch to the AWS CLI.

**Priya:** I'll be signed in to the portal already.

**Tomas:** Sign in to the chosen organization again anyway. From the moment the portal opens, you have 10 minutes in that browser. Link the AWS account, which is required even for one that's already linked, and answer **Customer use** if asked about its purpose. Then accept the **Platform Zero Data Retention terms**. For a later account, with those terms already accepted, linking is enough.